**`listGCPMembers`, `addGCPMembers`, `removeGCPMembers` (Zoom Phone API)**

`listGCPMembers`, `addGCPMembers` and `removeGCPMembers` are the Zoom Phone API operations for the members of a call pickup group, where GCP stands for group call pickup. The Phone reference in the partner-built Zoom plugin for Claude shows listing and adding on one shared path. Removal uses a longer path that names an `extensionId` as well as the `groupId`.

```
GET    /phone/group_call_pickup/{groupId}/members                listGCPMembers
POST   /phone/group_call_pickup/{groupId}/members                addGCPMembers
DELETE /phone/group_call_pickup/{groupId}/members/{extensionId}  removeGCPMembers
```